# Two Python loops for Managed Agents custom tools

A Claude Managed Agents client written with the `anthropic` Python SDK answers custom tool calls by watching a session's events. A custom tool is one that the client itself executes. Two loop designs cover this job, and they differ in how much failure they survive.

The simple streaming loop is a single `with client.beta.sessions.events.stream(session.id) as stream:` block. For each `agent.custom_tool_use` event it reads `evaluated_permission`. On `allow` it runs the tool and sends a `user.custom_tool_result`. On `ask` it gets the user's answer, sends a `user.tool_confirmation`, and runs the tool if approved. On deny it does nothing, because the server answers the call itself.

That brevity has costs. The loop has no handling for a stream that drops or a process that restarts. An error raised by a tool stops it, and so does a send that fails. One gap is subtler: an interrupt can close a call before its tool has started, for instance while a person is still deciding whether to approve, and the simple loop executes the tool anyway.

The reference custom tool loop covers all five cases: dropped streams, restarts, tool errors, failed sends, and interrupts that close a call early. It derives the state of every call from the session's own events, which is what lets it reconnect or start over in a new process. It also answers several calls side by side and retries sends that fail.

For a client that real users depend on, the reference loop is the place to begin whenever a call can need approval or can take over 325 seconds.